**Checking whether a server can be routed through an MCP tunnel**

A server that accepts callers without OAuth does not qualify for a Claude Enterprise MCP tunnel, and neither does one that uses a transport other than Streamable HTTP. A server that passes both checks still has to stay within the limits for MCP servers. Transport, OAuth and limits are the three things an engineer confirms for each MCP server before routing to it from the tunnel stack.